Kenji works on three remote Linux build machines from his Windows laptop, opening a coding session on each over SSH. One of them shows a card about a Claude Code version, and before writing to the infrastructure team he wants to be sure which machine is at fault.

The card tells him. His company uses a corporate launcher, its own program for starting Claude Code, for Code sessions in Claude Desktop on 3P. Sessions on a macOS or Linux host over SSH can go through it from any device, Windows included. When the launcher runs a version that Claude Desktop doesn't accept, a card appears, such as `Your organization's launcher started a different Claude Code version`, and over SSH its title also names the host. Kenji can quote that title in his ticket. The launcher is named in that host's Claude Code `managed-settings.json` file or `managed-settings.d` folder.